Human approval is required before certain eDiscovery actions taken from Claude go ahead. Deleting a file (`delete_file`), creating a production (`create_production`), running a document action (`run_document_action`) and creating a project (`create_project`) all fall under this requirement, because those four tools are labeled destructive. The rule is part of the Epiq Discover listing in the Claude marketplace, which provides tools for the Epiq Discover platform.